Incognito chats are separated from Claude's memory in both directions. For a user who has Claude's memory in use, starting an incognito chat won't use the memory that already exists. What is said during the incognito chat will not be included in future memory entries either. An incognito chat is a temporary conversation that also isn't saved to the user's chat history.